**Two leftover prototypes at a real-estate listing writer**

After a month of experiments, a small agency has three versions of its property-description writer set up in Claude Platform OAuth. One is ready for estate agents, one needs adjustments, and one was a dead end. The lead developer has been leaving the dead end untouched, unsure whether an app can be altered or removed once it exists.

All three apps use Linked billing, a feature of Claude Platform OAuth, and the developer of a Linked billing app can publish it, change it, or delete it. Each version maps to one action: publish the finished writer, change the one that needs work, and delete the abandoned prototype.

Before publishing, the agency should weigh the platform's status. Claude Platform OAuth is a Beta Service (prerelease software), so endpoints, parameters, and behavior can change, and it might not be suitable for production use.